Token counting and batch jobs hit the same wall as ordinary Claude API calls when a request forces tool use. On Claude Opus 5.5/5.6, Claude Sonnet 5.5/5.6, Claude Fable 5.1/5.2 and Claude Mythos 5.1/5.2, a `tool_choice` of type `"any"` or `"tool"` returns 400 `tool_choice: type "tool" and "any" are not supported for this model.`, including on `count_tokens` and Batches. Switch to structured outputs, or tell the model in the prompt to call the tool, use `strict: true` for schema-valid arguments, and set `tool_choice` to `{type: "auto"}`.